**Dynamic workflows are on by default, so should I upsize every server right away, or is there something to watch for first?**

Watch how many workflow agents run at the same time. On self-hosted Claude Managed Agents, dynamic workflows (beta) let an agent write a script that starts many agents as a background workflow run. With the default `scheduler.max_concurrent_turns`, a server runs at most 128 of those agents at once. The trigger for resizing is runs that often approach that number, rather than the feature simply being enabled. Once you see that pattern, give each server 4 vCPUs and 8 GiB of memory, and add 1 GiB if you use the Files API. Kubernetes takes the values under `server.resources` in the server values file, and on Docker Compose you size the host.